A training coordinator named Lucía has to decide whether a download is worth assigning as reading for staff who will package their routines for Claude. She wants the table of topics before committing anyone's afternoon.

Anthropic's "A complete guide to building skills for Claude," dated January 29, 2026, is about skills, which teach Claude a workflow once for consistent reuse. According to Anthropic, readers learn the technical requirements and best practices for skill structure; patterns for standalone skills and for MCP-enhanced workflows; patterns that have worked across different use cases; and how to test, iterate on and distribute their skills. The guide also covers common troubleshooting patterns. For Lucía's staff, that spans the work from structuring a first skill through testing it and handing it to colleagues.